To read a tenant's list of sensitivity labels and verify the role of the person connecting it, Claude's Microsoft 365 connector has a Microsoft Entra administrator sign in separately. Files and email are not read in that sign-in, which relies on four permissions: `SensitivityLabel.Read`, `User.Read`, `profile` and `openid`. When the connector performs its own label checks, the permissions in its permissions list are enough and nothing extra is needed. The administrator step is known as sensitivity label setup.